**Someone told me the stripe skill in Windsor.ai for Finance can create customers as well as analyze payments. True?**

True. The stripe skill in the Windsor.ai for Finance plugin for Claude analyzes Stripe payments and subscriptions through Windsor.ai, and it also creates customers and subscriptions. It is meant for when the user asks about Stripe charges, revenue, refunds, fees, payouts, balance or invoices. Creating Stripe customers and subscriptions is also listed under the plugin's finance-manage skill, which makes confirmed changes in Stripe and QuickBooks Online. The plugin is made by Windsor.ai and listed in the Claude marketplace.